The shared HTTP wrapper at an electric utility gives up on any request after 30 seconds. A job that dry-runs the company's plugin repository against Claude Enterprise keeps dying at that mark, with no result to show.

Marketplace validation in the Plugins API, through either `validate_repository` or `validate_archive`, can run for up to 120 seconds. The client's timeout should be set well over 120 seconds; a value of exactly 120 leaves no room for the answer to arrive.

The job also needs to recognize the case where validation itself runs out of time. A validation that does not complete within 120 seconds says so in the report, in the field that is set when nothing could be validated:

```json
{ "manifest_error_code": "marketplace_validate_deadline_exceeded" }
```

These endpoints are for Claude Enterprise organizations and take an Enterprise Admin API key with `read:plugins` or `write:plugins`.